**Losing an authorization code after the billing scope is removed**

If `billing:attribution` has been taken off your app in Claude Platform OAuth (beta) and your back end then exchanges a code, the exchange fails and the authorization code is spent. The error is the same one that the PAR (pushed authorization request) and token endpoints give in two other situations: asking for a scope that the app may not use, and sending `scope` while refreshing a billing connection's tokens. Its name is `invalid_scope`.